The engineering group at Rashid's company has several hundred people, yet his membership report shows exactly 20 of them. He is an operations analyst at a Claude Enterprise organization, the only kind that can use the RBAC Groups API, and he suspects a bug.

Nothing is broken. The List RBAC Group Members endpoint of the Claude API returns results in pages, and the optional `limit` query parameter decides how many items one page holds. When it is omitted, the default of `20` applies. Accepted values run from `1` to `1000`, so Rashid can ask for the maximum:

```bash
curl "https://api.anthropic.com/v1/organizations/rbac_groups/$RBAC_GROUP_ID/members?limit=1000" \
    -H 'anthropic-version: 2026-10-21' \
    -H "Authorization: Bearer $ANTHROPIC_API_KEY"
```

A group with more than 1000 members still needs further requests, using the `next_page` token from each response as the `page` parameter.